# Worked example: when does a non-streaming attempt in Claude Code end?

Two clocks govern a non-streaming request attempt in Claude Code, and the earlier one ends it. The request timeout equals `API_TIMEOUT_MS` if that is positive, and otherwise 300 seconds in a local session. The body idle timeout, on connections where it runs, defaults to 5 to 6 minutes with no response.

Assume a local session behind a slow proxy that sends nothing back, with the body idle timeout running at its default.

| `API_TIMEOUT_MS` | Request timeout | Attempt ends at |
| :- | :- | :- |
| unset | 300 seconds | 300 seconds |
| `120000` | 2 minutes | 2 minutes |
| `1800000` | 30 minutes | 5 to 6 minutes |
| `0` | 300 seconds | 300 seconds |

The third row shows that a higher `API_TIMEOUT_MS` doesn't move the body idle timeout. The fourth shows the limits of `0`. That value turns off the general request timeout, yet the non-streaming attempt retains its 300 seconds and can still end in `Request timed out`. For streaming requests, `0` leaves the first-byte deadline and the body idle timeout in place wherever they apply.

Now suppose the developer in row three runs a version before v2.1.328. Raising `API_TIMEOUT_MS` was the correct first step for a slow proxy, but the timeouts continue. The next step is updating to v2.1.328 or later and reading the new error. When the message extends beyond `Request timed out` and names an environment variable, the developer does what it says, and the phrase `No data arrived` identifies the body idle timeout as the cause. A developer unable to update sets `API_FORCE_IDLE_TIMEOUT` to `0`.